`/analyze` is a skill in the Data Analyst plugin, named `data`, which Anthropic publishes in its GitHub repository anthropics/knowledge-work-plugins. Its job is to answer data questions at any scale, from a quick lookup through a full analysis to a formal report. The user types the command followed by a question in ordinary language:

```
/analyze <natural language question>
```

One example given for it is a simple lookup:

```
/analyze How many new users signed up in December?
```